Once an agent declares the GitHub MCP server, a Claude Managed Agents (beta) session still has to provide its OAuth credential and the code to work on. The credential comes from a vault, and the code comes from cloning the repo at branch `main` with a separate token. Both are arguments to `client.beta.sessions.create()`: the vault in `vault_ids`, the repo as a `github_repository` resource. TypeScript:

```ts
const session = await client.beta.sessions.create({
  agent: agent.id,
  environment_id: envId,
  vault_ids: [vaultId],
  resources: [
    {
      type: 'github_repository',
      url: 'https://github.com/owner/repo',
      authorization_token: process.env.GITHUB_TOKEN,
      checkout: { type: 'branch', name: 'main' },
    },
  ],
});
```